**What to review before trusting an MCP debugging setup**

Someone assessing the risks of testing Model Context Protocol (MCP) servers with `@modelcontextprotocol/inspector` has five subjects to look at: stdio servers, the storage of secrets, use with Docker, the token held by the web backend, and the daemon behind the experimental `mcpdo` connection client. Together they form the threat model of the MCP Inspector. Secret storage carries a specific warning: on machines that lack an OS keychain, such as headless and SSH sessions, secrets land in `~/.mcp-inspector/secrets.json` with no encryption unless the user provides a key.